**The Quality Register row in `ncr-writeup`**

The Quality Register row is the record that Claude for Manufacturing's `ncr-writeup` skill writes for each nonconformance report (NCR). Its key is `<site>_<ncr_ref>`. It holds the status, a containment summary, the escape clock (the contractual deadline for notifying a customer who received suspect parts), the recurrence finding, and whether the previous fix held. The `status` field reads `blocked` when no requirement could be located, `awaiting_approval` until the quality owner approves the NCR, and `open` after that approval.